An architecture firm's internal assistant uploads blueprints to Anthropic once and refers to them in later requests. The firm has Legacy zero data retention (Legacy ZDR) for the Claude API, every upload succeeded, and the developer concluded that the files were covered.

Success does not show that. Under Legacy ZDR, a request using an ineligible feature is not blocked unless the feature eligibility table says otherwise. Such features are stateful: the Files API (`/v1/files`) stores your files, the Batch API stores your jobs, and code execution runs in persistent containers. Using one steps outside Legacy ZDR for that specific data, which follows the feature's documented policy.

The blueprints stay until they are explicitly deleted or reach their configured expiration. To discuss deletion options for non-ZDR features, contact your Anthropic account representative.